A scheduled job for a tide-table fishing app gets its Claude API key from a small `print-key` helper through a pipe. The developer also planned to pipe the request's YAML body into the same command, and the two can't share that channel.

The `ant` CLI, the Claude API's command-line tool, reads a credential from standard input with `--api-key-stdin` for an API key or `--auth-token-stdin` for a bearer token. Each of these flags reads all of standard input, which leaves nothing there for a body document. The request body for that command has to go in flags:

```bash
print-key | ant beta:agents create \
  --api-key-stdin \
  --name "My Agent" \
  --model '{id: claude-opus-5-6}'
```

Structured fields such as `--model` accept a relaxed YAML-like syntax or strict JSON. The agents resource in this example is in beta.